For customer-managed encryption keys (CMEK), the Compliance API Activity Feed from Anthropic reports configuration changes. It does not list key operations, such as the wraps and unwraps of data keys that Anthropic requests from your key management service. Those can be recorded by the audit log in your own cloud.